An associate at an investment firm has to test a thesis about a sector. Normally he pulls historical financials in one tool, skims old due diligence reports in another, and computes returns in a spreadsheet, starting over whenever a finding raises a new question.

Claude's Databricks connectors let one analysis cover all three. Claude can combine database queries through Genie (plain English to SQL), vector searches through AI Search (search by meaning), and Unity Catalog functions (the firm's custom Python or SQL logic). To validate the thesis, Claude might query historical financial performance from the portfolio database, search past due diligence reports for similar sector investments, and apply the firm's proprietary IRR (internal rate of return) function to model expected returns. Claude can also explore iteratively: it queries, analyzes the initial results, and refines later searches based on what it found. Each Databricks server must be added as its own connector.